**Q: We already trace our backend with OpenTelemetry. How do I get the Claude API's spans to appear in the same trace as our own work, and what will the hierarchy look like?**

Make the Anthropic SDK call while one of your own spans is active. A span is the record of one operation in a trace, and spans nest. Calling the SDK from inside yours gives three levels: your span is outermost, it contains the SDK span, and the SDK span contains the API span. In Python:

```python
from anthropic import Anthropic
from opentelemetry import trace

client = Anthropic()
tracer = trace.get_tracer("my-service")

with tracer.start_as_current_span("summarize_issues"):
    client.messages.create(
        model="claude-opus-5-6",
        max_tokens=1024,
        messages=[{"role": "user", "content": "Hello, Claude"}],
    )
```

Register your tracer provider with `trace.set_tracer_provider(provider)` before this runs.